A procurement analyst named Tomás is writing a short memo on software that his company's research group has asked for. One request is the Benchling connector for Claude, and he needs a sentence on how the vendor positions itself, with the wording attributed correctly.

Benchling's listing in the Claude marketplace supplies that wording. It describes Benchling as "the leading R&D platform built for AI-first science," and it calls the scientific AI that the connector brings into Claude "best-in-class." R&D stands for research and development. Both phrases are the listing's own description of the product, so Tomás puts them in quotation marks and credits them to the listing at claude.com/marketplace/plugins/benchling.